A hobbyist named Ravi wants tilted section titles and larger text on the rows that show Claude running a tool in the Claude Desktop app's Code tab. Neither idea fits what those parts allow.

He's writing a Claude Code mod, a plugin that passes a `style` object to `$.theme.set`, and each key of that object takes a fixed set of properties:

- `Text` and `Heading` accept only text properties, such as `color` and `fontSize`.
- `UserMessage` and `AssistantMessage` accept text properties, box properties such as `backgroundColor` and `radius`, and `rotate`, which tilts a message.
- `ToolUse` accepts `color`, `fontFamily`, and box properties.

Ravi can therefore tilt whole messages but not headings, and can give tool rows a font family or border but no `fontSize`. All of this requires Claude Code v2.1.329 or later and shows only in the Desktop app's Code tab.